How a customer-managed encryption key (CMEK) gets checked depends on the cloud. On Claude Models on Google Cloud (Anthropic managed), you verify and attach it through the CMEK setup procedure for Google Cloud KMS. On Claude Platform on AWS, attachment to a workspace is what validates it. AWS offers register where Google Cloud offers create, and both add get, list, update and delete. The Admin API path in each case is `/v1/organizations/external_keys`.